When a plugin misbehaves, a retailer's help desk tool tries to email whoever made it. For many plugins there is no address, and for some there is no person at all.

The Plugins API for Claude Enterprise organizations records the creator in the plugin object's `created_by` field. A person working in claude.ai appears like this, and `email_address` might be `null`:

```json
{"type": "user_actor", "user_id": "user_...", "email_address": "..."}
```

A plugin created with an API key appears like this:

```json
{"type": "api_actor", "api_key_id": "apikey_..."}
```

The whole field is `null` when no creator is recorded, as with plugins synchronized from Git. Other actor types might also appear. The tool should branch on `type`, send email only for a `user_actor` with an address, and route API keys, `null` values, and unrecognized types to a fallback contact.